Before an annual review, the head of portfolio construction at a family office has a list that goes beyond routine reports. He wants to see how the holdings would fare in past market shocks, find a way to offset an unwanted factor bet, and check how well the risk model is doing.

The Omega Point connector for Claude groups such work under "deeper analysis," which has four capabilities: historical stress tests, a factor hedge finder, earned-vs-bought analysis and risk-model evaluation. Historical stress tests fit his first item, the factor hedge finder fits the second, and risk-model evaluation fits the third. Earned-vs-bought is the remaining capability in the group. He requests these from Claude in plain language after authenticating with his own Omega Point credentials.